An empty answer at the token prompt creates no Secret when you load a setup token into a Helm install of a Claude Enterprise MCP tunnel. The token, which an Owner creates under **Setup tokens** for replacing a setup-created certificate authority (CA), is tested before it is piped to `kubectl`:

```bash
kubectl -n mcp-tunnel delete secret tunnel-setup --ignore-not-found
(
  printf 'Setup token: '; read -rs TOKEN; echo
  [ -n "$TOKEN" ] && printf %s "$TOKEN" |
    kubectl -n mcp-tunnel create secret generic tunnel-setup \
      --from-file=setup-token=/dev/stdin
)
```

Seeing `secret/tunnel-setup created` confirms that the `tunnel-setup` Secret now exists.